**Q: I'm new to Anthropic's claude-tag-plugins repository. What does its PagerDuty plugin actually document about the API, and where do I find setup details?**

The PagerDuty plugin has a skill called pagerduty-api, and its endpoint reference is the file `references/api.md`. That file covers incidents, alerts, log entries, services and integrations, escalation policies, schedules and overrides, on-calls, users and contact methods, teams, priorities, tags and maintenance windows, business services and the status dashboard, analytics, and Events API v2.

Setup is documented elsewhere. Request setup, auth headers, the `pagerduty()` curl helper and the split between the REST API and Events API v2 are in the skill's SKILL.md, under Request setup. For PagerDuty's official documentation, the reference points to `https://developer.pagerduty.com/api-reference/`.